**Does the advisor reminder work better as a text block next to my `tool_result` blocks, or on its own?**

Send it separately. In Anthropic's testing on Claude Haiku 4.5 and Sonnet executors (the models doing the task and consulting the advisor), the two layouts behaved equivalently, so there's no performance gain from a sibling block. The separate message keeps the reminder clearly distinct from tool output, and the Messages API treats consecutive user messages as valid. For an agent using the beta advisor tool, the Python looks like this, where `results` is your list of `tool_result` blocks and `NUDGE_TEXT` is the reminder string:

```python
messages.append({"role": "user", "content": results})
messages.append({"role": "user", "content": NUDGE_TEXT})
```

Tool results go first and the reminder goes second.